**`connector_requests`: one entry per connector or one per ask**

`GET /v1/organizations/connector_requests` returns one entry per connector that current members of a Claude Enterprise organization asked for, showing who decided and a status of `pending`, `approved` or `denied`. Adding `/{directory_connector_id}` narrows it to one connector, and adding `/{directory_connector_id}/requesters` returns one entry for each time a current member asked. The ID is the request's `directory_connector.id`. These beta Connectors API paths are unavailable with HIPAA readiness enabled.

```bash
curl --fail-with-body -sS \
  "https://api.anthropic.com/v1/organizations/connector_requests/$DIRECTORY_CONNECTOR_ID/requesters" \
  -H "x-api-key: $ANTHROPIC_COMPLIANCE_ACCESS_KEY" \
  -H "anthropic-version: 2026-10-21" \
  -H "anthropic-beta: ce-connectors-2026-09-16"
```

The key needs `read:compliance_org_data`, with the Compliance API on.